**A coworker's reasoning: "Claude's browser tool qualifies for zero data retention, nothing gets kept, so HIPAA comes along for free." Does that logic hold?**

No. The two statuses are assigned separately, and for the browser use tool they come out differently. Zero data retention (ZDR) is marked Eligible, with restrictions that apply to Covered Models. HIPAA is marked Not eligible, and the tool is not covered under HIPAA readiness.

So a Messages API request that declares `browser_toolset_20260801` can fall under a ZDR arrangement and still have no HIPAA coverage. One more trap for your coworker: requests that include the browser use tool are not blocked, so no rejection will point out the gap between the two statuses.